A backend developer at a fitness studio, Tomás, is writing the endpoint that lets members join live workout classes over Zoom's Video SDK. He needs to decide which pieces of information a request must carry before his server hands out a join token.

The Video SDK Token Contract Test Spec, part of the partner-built Zoom plugin in Anthropic's knowledge-work-plugins repository, marks two inputs of the backend token contract as required. The first, `sessionName`, is the session or topic identifier used for the join, so it says which class the member is entering. The second, `userName`, is the display name shown in the session. Tomás can treat both as mandatory for every client, because the spec uses the same contract for Android, iOS, macOS and Unity. The other two inputs, `roleType` and `expirationSeconds`, are optional.